Switching a discounted cash flow (DCF) model between scenarios does not change its market inputs: current stock price, shares outstanding, formula-based market cap and net debt (net cash when negative) sit in a Market Data section marked as not case dependent. The switch itself is a selector cell in the sheet header that takes 1 for Bear, 2 for Base or 3 for Bull, paired with a formula-driven display of the case name. This arrangement is specified in the dcf-model skill of Anthropic's financial-services repository.